**Q: I'm new to this plugin. What answers can `/employment-legal:worker-classification` actually come back with, and what happens if it's a toss-up?**

Step 4 of the skill, from Anthropic's claude-for-legal repository, has Claude state the most accurate classification for the proposed engagement, choosing from five: Employee (W-2), Independent Contractor (1099), Temp via staffing agency, Vendor/SOW (a company-to-company engagement), or Unclear / close call. The last option covers a toss-up, meaning the facts cut both ways under one or more of the tests that were applied. In that case the skill requires more than the label: Claude has to say which test is the problem and explain why.